**Decision guide: where to make the fix when a full claude-api eval report looks wrong**

An eval built with `/claude-api build-eval` stores its results in `.claude/hillclimb/<flow>/`, and the claude-api skill's full viewer, `build-report.mjs`, renders them as `report.html`. Defects in that page start in different places. The symptom identifies which one to edit, and the report is rebuilt afterward.

**Edit a directory name** when the header lists fewer variants (versions of the app that were run) than expected. The full viewer accepts only `baseline` and `v<N>` and silently skips the rest. A directory called `shorter-prompt`, for instance, would be left out until it is renamed to something like `v1`.

**Supply the change files** when a variant is listed but its diff drawer is empty. That drawer opens from any non-baseline row of the Summary table and is meant to show a diff and a rationale. Emptiness means `change.md` / `change.patch` are missing for that variant.

**Correct the runner's trace writer** when the Transcripts tab is malformed. Opening at least two examples should reveal a collapsible system prompt card, separate bubbles for user and assistant turns, and a card for each tool call and result. Raw `{"type": "tool_use", ...}` text inside a bubble, dropped turns, or a single giant blob all indicate the wrong trace format.

**Add a `label`** when the metric panel above the Eval table shows an id that needs explaining. The panel should read cleanly by itself. Problems of this kind are fixed in `_state.json` or in the runner's `grade` output.